Two pull requests at Daniel's analytics startup came back without a risk rating. One was huge and the rating seemed to give up partway. On the other it apparently never began. Daniel wants to tell these cases apart.

His rating is a classifier in Claude Approvals, the public beta on Team and Enterprise plans that decides who approves a pull request. A classifier answers a question about a change, and a rule's condition reads the answer. When a run ends with no answer, the condition normally reads one of two values:

- `incomplete`: the run ended by itself without a usable answer, such as at its time or cost limit.
- `error`: the run failed to start, was broken off, or ran longer than the check waits.

So the large pull request, if it hit the limit set under `budget`, reads `incomplete`. The one that failed to start reads `error`.